**Testing an MCP server with `curl`**

`curl` is enough to test a new MCP server, the kind of program that gives Claude tools to call, before Claude is involved at all. Start the server in one terminal, then POST MCP requests to it from a second one. Two requests cover the basics: `tools/list` asks which tools exist, and `tools/call` runs one of them. For a JavaScript server built on the MCP TypeScript SDK and listening on `http://localhost:3000/mcp`, the first check looks like this:

```bash
curl -sS -X POST http://localhost:3000/mcp \
  -H 'Content-Type: application/json' \
  -H 'Accept: application/json, text/event-stream' \
  -d '{"jsonrpc":"2.0","id":2,"method":"tools/list","params":{}}'
```